A no-code chatbot builder is getting a settings panel where customers adjust a connected service as a whole and then fine-tune individual actions. Its developer is unsure whether the two levels need different forms.

A single form serves both. The builder relies on the MCP connector, a beta Messages API feature for remote Model Context Protocol (MCP) servers. Within an `mcp_toolset`, `default_config` applies to all tools and each `configs` entry applies to one tool, and both take the same pair of booleans:

```json
{
  "type": "mcp_toolset",
  "mcp_server_name": "example-mcp",
  "default_config": {
    "enabled": true,
    "defer_loading": false
  },
  "configs": {
    "specific_tool_name": {
      "enabled": true,
      "defer_loading": true
    }
  }
}
```

`enabled` (default `true`) says whether the tool is on. `defer_loading` (default `false`) keeps the tool's description from the model initially and is used with the tool search tool. A per-tool value overrides the set-level one.